# Sharing Claude Code techniques across a team

A champion, in the sense of Anthropic's Claude Code champion kit, is a team member who uses Claude Code well, talks about it openly, and makes it easy for colleagues to follow. The kit gives champions a quick-reference sheet that stands alone: it can be pinned in a team channel or handed to someone without the rest of the guide.

The sheet lists seven techniques, chosen because they most reliably turn a first trial into daily use:

1. Providing context with `@file` and `@directory/` references
2. Reviewing intended changes in plan mode
3. Running `/init` to generate `CLAUDE.md`
4. Reusing workflows as skills
5. Configuring a Stop hook for a desktop notification when a long task completes
6. Pasting failing tests or stack traces back to Claude
7. Stating the scope of an edit

Skills lend themselves to sharing. A skill is a saved workflow, created by placing a `SKILL.md` file in `.claude/skills/<name>/`. The result is a `/name` skill available to the entire team, so `.claude/skills/ship/SKILL.md` yields `/ship`, which could run tests and lint before committing. Because skills are plain Markdown, a champion can post the file with a one-line description and colleagues can adopt it immediately.

One check comes before distribution. Claude Code receives frequent updates, so version-specific details in the kit may need confirming. A champion should compare them with the official documentation at code.claude.com/docs before circulating the sheet or any other part of the kit internally.